**What decides the fate of a session's outbound request?**

Within a Claude Code agent proxy profile, the handling of an outbound request from a session is settled by a rule that matches the request, known as an agent proxy rule. New rules can be tracked through the Compliance API by calling `GET /v1/compliance/activities`. Each creation entry gives the rule's identifier, such as `"apr_01HX..."`, in `rule_id` and the owning profile's identifier, such as `"capp_01HX..."`, in `profile_id`. The type to look for is `ccr_agent_proxy_rule_created`.